Removing entries is the very change that a tamper-evident record exists to detect, so Anthropic keeps an organization's committed Access Transparency events with no expiry. Leaving Access Transparency deletes nothing: the history remains readable at the same endpoints, and a later re-enablement continues it. Deleting the organization does not remove it either. Each event's serialized leaf fields stay in the entry bundles as long as the record lasts. These retention rules describe the Access Transparency transparency log, a beta part of the Compliance API.